**Is running Claude Managed Agents on our own infrastructure open to every Claude Console user, or is it gated?**

It's gated. Self-hosted Claude Managed Agents requires access, and the way to request that access is to contact your Anthropic account team. Having a Claude Console login doesn't by itself mean you have it.

Check first whether someone has already done this. Access can belong to a Claude Console organization, so if you're a member of an organization that already has it, sign in to the Claude Console at https://platform.claude.com and switch to that organization. If none of your organizations has access, your Anthropic account team is the place to ask.